**I've bid on Chilean public tenders for years, and pricing is always the hard part. Does the Masnet plugin for Claude do anything about that?**

It has a skill for it. `masnet-mercado-y-precios` analyzes prices and the market of Chile's public procurement using Masnet. The skill is meant for questions such as what price to bid on a line, whether your price is competitive, and how much is paid for a product. Beyond the analysis, the Masnet plugin can also prepare bid lines and quotes when you authorize it, and you then confirm those in Masnet yourself.